A tester at an events company files an odd bug. Attendees who arrive at the start of a virtual workshop see everyone, but anyone who comes in ten minutes late sees blank tiles for people whose cameras are clearly on.

The cause is documented in the Zoom plugin's video-rendering guide, part of a partner-built Claude plugin in Anthropic's `knowledge-work-plugins` repository. In the Zoom Video SDK for Web, apps render remote video by listening for `peer-video-state-change`, the event that signals a remote user starting or stopping video. A user who joins a session that already has participants with video on does not receive that event for those participants.

An app that relies on the listener alone therefore never draws them. It must render their videos manually after joining, by going through `client.getAllUser()` and calling `stream.attachVideo()` for each other participant whose `bVideoOn` is true.